Joining an open-source project, Ibrahim finds its coding conventions in a file named `AGENTS.md` and starts pasting them into Claude Code at the start of each session.

The pasting is unnecessary. `cc-plugin-agents-md`, a mod built into Claude Code, loads `AGENTS.md` as project instructions. A mod is a plugin whose event handlers run inside Claude Code, and this one is on in every session apart from the ones that can't read `AGENTS.md`. Ibrahim can confirm it by running `/plugin` and searching the **Built-in** tab for the name, or the **Installed** tab before v2.1.333.

If he later works in a repository where he doesn't want that file loaded, he has two options: disable the mod in `/plugin`, or choose which instruction files load. Starting with `--safe-mode` won't do it, because that flag doesn't stop built-in mods.